As little as 30 minutes is the time Anthropic gave, in its May 1, 2025 announcement, for a developer to build a custom connection between Claude and a tool. The developer can follow Anthropic's documentation or rely on a solution like Cloudflare, where OAuth authentication is built in along with transport handling and integrated deployment. The result is the developer's own Claude Integration.